Cloud tasks in the new Claude experience, which merges Claude Cowork and chat, let a user step away while Claude works. More involved tasks keep running in the cloud even when the user closes the laptop or leaves the page, and the result is waiting in the conversation on return. There is one exception: a task that uses files or apps on the user's computer needs Claude Desktop open. The new experience is on Pro, Max, and Ultra plans, and on Team and Enterprise where Chat and Cowork unified is turned on.